`disableDirectMcpSkills` is a managed-only Claude Code key that controls skills from MCP servers other than claude.ai connectors. Set it to `false` to turn those skills on for Team and Enterprise plans or a cloud provider, or to `true` to turn them off. Skills from MCP servers need Claude Code v2.1.331 or later, and v2.1.347 or later on a cloud provider.

```json
{
  "disableDirectMcpSkills": false
}
```